How many tokens did a call use, and which model answered it? A Claude Messages API response tells both. A greeting to `claude-opus-5-6` might report 12 under `input_tokens` and 6 under `output_tokens`, both nested in `usage`, with the model ID in `model`. A value like `"end_turn"` appears in `stop_reason`, and `stop_sequence` can be `null`. An identifier such as `msg_01XFDUDYJgAACzvnptvVoYEL` is the `id`. The response also has `type: "message"`, `role: "assistant"` and the reply blocks in `content`.